Matter workspaces in the litigation-legal plugin of Anthropic's claude-for-legal repository give every case its own folder, and they are enabled by default. When they are on and no matter is active, the privilege-log-review skill has Claude ask which matter applies, offering the user two routes: run `/litigation-legal:matter-workspace switch <slug>` or say `practice-level`. Claude then loads the active matter's `matter.md` for context and overrides, and writes its outputs here:

```
~/.claude/plugins/config/claude-for-legal/litigation-legal/matters/<matter-slug>/
```

Another matter's files are never read unless `Cross-matter context` is `on`.